**`e.isReadOnly` in Claude Code mods**

`e.isReadOnly` is a field on the `tool.check` event that a Claude Code mod receives. It is set when the tool reports the call as read-only, so it reflects the tool's own report about that call.

```
e.isReadOnly
```

A mod's hook can read the field to let those calls through and ask about the others. One example is a `tool.check` hook that lets read-only GitHub calls through and asks a person about the rest.